The post-parity burndown prompt (`prompts/06-post-parity.md`) in Anthropic's Claude Code Migration Kit contains two placeholders to fill in before use: `[target tree]` and `[reviewer model]`. The first names the tree from which Claude collects the port's `BUG(port)`, `TODO(port)` and `PERF(port)` markers. The second names the model that reviewers run on, and its value comes from the Model plan that was signed off at the migration's feasibility gate.